**Error handling in the mcp-integration skill**

The plugin-dev plugin's mcp-integration skill divides error handling for Model Context Protocol (MCP) servers in Claude Code plugins into three kinds. Connection failures are handled by providing fallback behavior in commands, informing the user of the issue, and checking the server URL and configuration. Tool call errors are handled by validating inputs before calling MCP tools, giving clear error messages, and checking rate limiting and quotas. Configuration errors are handled by testing server connectivity during development, validating JSON syntax, and checking required environment variables.